A research lab administrator sees that the receipt for a dataset bought by an automated agent has passed its check. She is about to mark the purchase as paid and delivered, and she stops to ask what the passing result covers.

With OnChainDiligence, whose `verify_receipt` tool verifies a receipt proof, the meaning is narrow. Its Claude marketplace listing says: "A VALID result proves receipt integrity and authenticity under the verifier contract only; it does not by itself prove safety, compliance, settlement, or service delivery."

She can therefore record that the receipt is intact and authentic under the verifier contract. The VALID result alone does not tell her that the payment settled or that the dataset arrived, and it does not show that the purchase was safe or compliant. She needs other grounds before marking it as paid and delivered.